Lorikeet's plugin for Claude lists eight tools that concern tools, integrations, APIs and authentication configurations:

```
list_tools
list_integrations
list_integration_endpoints
list_integration_instances
list_apis
get_api
list_auth_configs
get_auth_config
```

Lorikeet describes itself in its Claude marketplace listing as a platform that complex and regulated businesses use to provide customers with a universal concierge, through AI agents working across voice, chat and email.